Every rep at a payroll software startup pitches the product a little differently, and the product marketer is tired of re-explaining who it is for and why it beats the alternatives. He wants one document that can be used again and again.

The Lusha plugin for Claude has a component named `outreach-research` that builds such a document, which Lusha's marketplace listing calls a reusable outreach positioning brief. The brief answers four questions: what the user's company sells, to which personas (types of buyer), with what proof, and against which competitors. The component is used when someone asks to build, review or update a positioning brief, so the marketer can turn to it for a first version and again for later revisions. The plugin's `outreach-sequence` component drafts outreach messages from this brief.